Halfway through a release, the GitHub Actions workflow for a moving company's quote estimator loses its ability to authenticate, although nothing about its identity setup changed between steps. The job passes `ANTHROPIC_FEDERATION_RULE_ID` and the other federation environment variables straight to Terraform.

The cause is that `terraform apply` connects to the Claude API twice. Where the API accepts an identity token only once, which is the default on GitHub Actions, those environment variables fail. They are no substitute for a profile.

With the Anthropic Terraform provider (`anthropics/anthropic`, in beta), the pipeline should use a Workload Identity Federation profile and select it by setting `ANTHROPIC_PROFILE` to the profile's name. A profile saves the access token from the first connection and has it ready for the second, so the single-use identity token isn't needed again.